# Troubleshooting: Claude Code treats a gateway model as the wrong version in Claude Desktop on 3P

**Symptom.** A gateway ID was repointed to Claude Sonnet 5, and the entry in `inferenceModels` (the list of models shown in the picker) was updated, yet Claude Code still uses Sonnet 4 for it.

```json
[
  {"name": "acme-claude-sonnet-4", "behavesAs": "claude-sonnet-5"}
]
```

**Cause.** `behavesAs` exists to name the Claude model behind an ID that the app cannot identify. Here the `name` already includes a Claude model name with its version, so Claude Code goes by that model and disregards `behavesAs`.

**Fix.** The correction depends on what the ID serves.

- If it really serves the model in its name, enter that same model in `behavesAs`.
- If it serves another model, rename the ID so that it holds no version.

```json
[
  {"name": "acme-main", "behavesAs": "claude-sonnet-5"}
]
```

**After renaming, check two things.**

First, `name` has to be the provider's exact ID, which on a gateway is the ID returned by its `/v1/models` endpoint. Rename the model on the gateway as well as in the list.

Second, confirm the Auto mode requirement. Until its built-in check ends, Auto mode on a gateway needs `claude-sonnet-5` in `inferenceModels`, or an Opus or older Sonnet entry tagged by tier. The tag is `anthropicFamilyTier`, which states the Claude tier an entry stands in for. For a gateway that returns `claude-opus-4-8`, this entry qualifies:

```json
{"name": "claude-opus-4-8", "anthropicFamilyTier": "opus"}
```